**`--replay-user-messages` in the Claude Code CLI**

`--replay-user-messages` makes Claude Code re-emit user messages that it reads from stdin back on stdout, as an acknowledgment. It covers most user messages, not all of them. The flag has two requirements, one for each direction of the stream: `--input-format stream-json` and `--output-format stream-json`.

```bash
claude -p --input-format stream-json --output-format stream-json --verbose --replay-user-messages
```